A block entry in a Claude Tag Bundle refuses Claude's requests to a host, and it can also stand in the way of new credentials. When any of an organization's Bundles blocks a host on port 443, an attempt to add a credential for that host returns `credential_host_restricted`. Credentials that already exist for the host follow the order of precedence instead: a channel's Bundles come ahead of its workspace's, and a block entry wins at the same level. This applies to the Claude Tag API, a beta for Claude Enterprise organizations only.